Inventory went missing the first time the claude-for-manufacturing plugin's working data file was written, and its contract attributes the loss to a pulled input that had no tab. The rule is therefore that each record type pulled by `data-consolidate` gets a tab. In v1 those tabs live in a single queryable Excel workbook, one per entity, although the component that writes the file can be replaced as long as the agreed tabs and columns stay the same. That file is the consolidated dataset.